Exiting a Zoom meeting and ending it are two different actions in an app built on Zoom's Component View (`ZoomMtgEmbedded`), and only the host may perform the second. Ending the meeting is done with `endMeeting()`. Simply leaving it uses `leaveMeeting()`, which carries no host-only note in the Component View skill of the Zoom plugin in anthropics/knowledge-work-plugins.

```javascript
client.endMeeting();   // host only
client.leaveMeeting();
```